The example `access_policies` statement in the `/claude-for-msft-365-install:bootstrap` command is a deny rule for the Claude for Office add-in. It belongs in the per-user JSON that an organization's bootstrap endpoint returns:

```json
"access_policies": [
  { "effect": "deny", "action": "addin.access",
    "resource": { "type": "open_file",
      "identifiers": [{ "type": "mip_label_guid", "equals": "<guid>" }] } }
]
```

Its effect is `deny`, its action is `addin.access`, and its resource is an `open_file` identified by `mip_label_guid`. It denies add-in access to files whose MIP label GUID equals the given value. `<guid>` is a placeholder for the real GUID.